An `ant` CLI access token that manages a Claude Platform organization yet can't call Claude is the result of signing in with `--scope "org:admin"`. That option is the workaround when an admin sign-in stops with `This organization doesn't allow signing in without an API key`. The standard route keeps the scopes that a sign-in normally requests and adds `org:admin`, which extends its reach from one workspace to the whole organization. The flag for that route is `--admin`:

```bash
ant auth login --profile admin --admin
```